**I always thought of the Claude Managed Agents server as just a coordinator, with workers doing all the script execution. True when self-hosting?**

There's an exception you should know about: dynamic workflows. On a self-hosted server, this feature runs agents' scripts inside the server itself.

Dynamic workflows are in beta, and they're on by default. A new installation therefore has the feature active without anyone opting in, which is the opposite of features such as MCP servers, Git repositories, and web tools, which stay off until you set them up. As the operator, decide whether to keep dynamic workflows on, based on whether you want agents' scripts executing within your server.